**Full factorial grid versus staircase walk for Claude cost tuning**

A full factorial grid runs an app's eval on every pairing of Claude model tier and effort level. It will eventually find the cheapest configuration that meets the quality target, but it pays for each cell, and most cells lie in the expensive corner of the grid. The recommended alternative is the staircase walk. It treats model tier and effort as one two-dimensional surface and follows a path across it instead of sweeping the whole thing.